**When is a streamed response ID usable for the next thread turn?**

*I stream responses from the Claude API and get the message ID almost immediately. To shave latency, can I fire the next message thread request as soon as I have it?*

No, wait for the stream to finish. Message threads (beta, header `message-threads-2026-08-12`) do support streaming, and the response `id` shows up early, in the `message_start` event. That `id` is what you pass as `previous_message_id` in `"thread": {"type": "continue", ...}` on the next turn. Use it only once the `message_stop` event has arrived. A continue request issued before then can fail with a 404 error. In practice, save the `id` at `message_start` and send the next turn after `message_stop`.